**How long copied sign-ins last, and how far they reach**

A sign-in that normally ends when Chrome, Edge, Brave, or Firefox closes lasts 30 days once it's copied into the built-in browser of Claude Desktop on third-party (3P). Its reach can be wider than one site, since a single sign-on session may be copied too and open the organization's other websites. Claude acts on these sites as the signed-in user, within the admin's site policy and the site safety check. The cookies go away on expiry or through **Clear browsing data**, and not when an admin switches off the import key, `builtinBrowserDataImportEnabled` (version 20.12914.0 or later).